The command `ant apply`, part of the Anthropic CLI, underpins the recommended way to define agents and environments for Claude Managed Agents (beta). The definitions are written as files, kept in version control, and synced with the command. This route is recommended over creating them in application code. SDK calls such as Java's `client.beta().agents().create` and `client.beta().environments().create` remain available for situations that require programmatic provisioning.

```
ant apply
```